# Troubleshooting: an Enterprise member can't use Projects in Claude Code

Projects (public beta) let Claude coordinate parallel threads from one conversation. An organization controls them with the **Project coordinator** setting at **Organization settings > Projects**.

**Symptom: the caption "On for some roles" sits beside the Project coordinator toggle.**

*Cause:* a custom role in the Enterprise organization lacks one of the six permissions that Projects require.

*Fix:* select **Edit role access** beside the toggle to add what is missing. You can also open the role at **Organization settings > Roles** and compare it with the full list. The Chat section needs four permissions: **Chat**, **Code execution and file creation**, **Chat and Cowork unified**, and **Projects**. The Claude Code section needs two: **Claude Code** and **Claude Code cloud sessions**. Don't skip that second pair for people on a **Standard** or **Chat** seat, because they need it as well.

**Symptom: the role uses All generally available, and its members still lack access.**

*Cause:* Projects are in beta, so that option isn't enough.

*Fix:* turn on the **Projects** permission in the role.

**Symptom: a member opens a project and finds "Project coordinator is off for your organization. Ask your admin to turn it on." where the message box should be.**

*Cause:* the **Project coordinator** setting is off, which is how a Team or Enterprise organization turns Projects off. In this state the member can open, read, pause, archive, and delete projects, but can't send a message or start a thread.

*Fix:* ask an Owner to turn the setting on again at **Organization settings > Projects**.